**Starting fresh without quitting Claude Code**

After finishing one task in a Claude Code terminal session, a user may want a new conversation for the next task while keeping the option of returning to the old one. Both needs are met from inside the running session. The earlier conversation can be brought back with `/resume`, and the command that begins the new conversation is `/clear`:

```text
/clear
/resume
```